A maintenance supervisor is tired of retyping notes. He asks whether the new link to his maintenance system could simply close out work orders on its own, reasoning that it is only plumbing between two systems.

Under the custom-connector skill of the Claude for Manufacturing plugin, "A write path is never assumed, only granted." A write path is any route by which the connector changes data in the customer's system. Connectors are read-only by default. When a write is wanted, Claude is told to propose it and name its scope, and the write proceeds only on explicit approval.

Step 8 of the skill addresses the supervisor's argument directly. The connector follows the same draft-and-approve rule as the rest of the plugin, and it gets no exception for being infrastructure rather than a skill output.